A fintech company writes long investor-education booklets from a Go service, while a sister team does similar work in Java. Both maintain hand-written loops for continuing responses that stop early, and both would like to delete them.

The Anthropic SDKs can do the looping for Resumable Messages, the beta Claude API feature that continues a paused turn with a resumption token. A helper is passed when the client is created, along with a limit on how many resuming requests each turn may make:

| Language | Helper |
|---|---|
| Python | `BetaAutoResumeMiddleware` |
| TypeScript | `betaAutoResumeMiddleware()` |
| C# | `BetaAutoResumeHandler` |
| Go | `betaresumption.WithResumes()` |
| Java | `BetaAutoResumeInterceptor` |
| Rust | `beta_max_resumes()` |

The Go team uses `betaresumption.WithResumes()` and the Java team `BetaAutoResumeInterceptor`. Each underlying request is billed, and a turn that reaches the limit can still come back unfinished.